# Worked example: three 404s from the Claude Compliance API in which nothing was deleted

An operator reviews three HTTP 404 responses that a job received from Anthropic's Compliance API.

**First: the Activity Feed.** The job called `GET /v1/compliance/activities` and passed `claude_chat_created` to the `activity_types[]` filter, which takes activity-type strings of that kind. The response had type `not_found_error` and this message:

```text
Not found
```

This list call has no resource ID that could be missing. A bare `Not found` means that the request did not authenticate or that the path does not exist, and every endpoint can return it. The path is right, so the operator inspects `x-api-key` and finds a Developer API key (`sk-ant-api03-...`). The Compliance API takes keys starting with `sk-ant-api01-` or `sk-ant-admin01-`. This reasoning would not carry over to the Security posture endpoint, where the bare message does not signal failed authentication.

**Second: local sessions.** With the key corrected, the calls for sessions that run on users' machines all return:

```text
Local sessions are not available.
```

The list call fails in the same way as the calls for individual sessions. That pattern means the local session endpoints are unavailable to the parent organization, whichever session ID is sent. Because the state can be temporary, the operator leaves those IDs in the queue.

**Third: a remote session.** The messages endpoint for one cloud session returns 404, and the session is `pending`. Provisioning has not finished and no transcript exists yet. The endpoint keeps returning 404 until the session starts, so the operator schedules the fetch for later.